**Q: Can I hand break-trace two raw ledgers and have it find the mismatches for me?**

No, finding and classifying mismatches comes earlier. In the GL Reconciler plugin of Anthropic's anthropics/financial-services repository, the break-trace skill's description says: "Use after gl-recon has classified a break." A break is a disagreement between the general ledger (GL) and the subledger, and gl-recon is the skill that classifies it first.

What break-trace takes as input is one break row. That row carries the key, the GL values, the subledger values, the bucket and the likely cause. From that single row, break-trace traces the break to its source entries and produces a root-cause statement.